**Choosing how new sessions start, and seeing what uses up limits**

Mei launches many Claude Code sessions a day for her mobile app and used to adjust each one by hand after it started. She also wants hints about which habits consume her usage.

Claude Code 2.1.299 (October 14, 2026) added `/effort` and `/fast` in agent view to set what new sessions start with. Mei can choose there once, before launching more sessions. A bare `/model`, `/effort` or `/fast`, typed in agent view with nothing after it, opens a picker.

For her second question, the same release added warnings to `/usage`. They cover four things:

- max effort
- workflows
- always-on context
- large tool results

If Mei has been running sessions at max effort, `/usage` can warn her about it, and `/effort` in agent view lets her change the level for the sessions she starts next.